**Will my tuned prompt's gains carry over to a different model?**

*We spent weeks tuning a prompt for our Claude API app, and the eval score jumped. A good prompt is a good prompt, so the improvement should survive a model swap, right?*

Don't count on it. Prompt wins do not transfer across models. In benchmark measurements, prompt tuning gained +30 points on one model family and +15 points on another, and each gain was specific to the model it was tuned on. In another measured case, a newer model had a failure mode that could not be addressed through the prompt at all. For an eval-driven cost search, this means settling on the model first and tuning the prompt on that frozen model. Re-measure on your own eval, since your numbers will differ.